**A customer arriving from another platform with the same project**

Say an end customer's Google Cloud project contained EFS buckets for a different platform's organization three weeks ago, and the customer now wants to hold buckets there for a new platform. Three weeks falls inside the window, so a separate project is needed. The outcome would be identical had those buckets belonged to the customer's own organization. Enterprise Frontier Safeguards (EFS, beta) on Claude Models on Google Cloud (Google managed) lets a project hold EFS buckets for one organization only, and the lookback for another organization's buckets is 33 days.